Someone building a first Zoom Team Chat chatbot has one Beginner-rated option among the 10 official samples reviewed by the partner-built Zoom plugin in Anthropic's knowledge-work-plugins repository. The other nine are rated Intermediate or Advanced. According to the plugin's `samples.md` reference, first-time chatbot developers should begin with that lone Beginner sample, a Node.js tutorial series called chatbot-nodejs-quickstart, hosted at github.com/zoom/chatbot-nodejs-quickstart.